**The `managed-agents-2026-04-01` beta header**

`managed-agents-2026-04-01` is the beta header required to use session budgets, the hard per-session spend caps of Claude Managed Agents. Beta headers give access to experimental features before they become part of the standard API. Session budgets carry beta status on every model, and that status is the same on three platforms: the Claude API, Claude Platform on AWS, and Claude Models on Google Cloud (Anthropic managed).